A physics homework helper built on Claude Sonnet 4.6 gets both one-line unit conversions and multi-step mechanics problems. Its developer wrote a crude difficulty classifier that picks a fixed reasoning allowance for each question and passes it as `budget_tokens`.

Setting `budget_tokens` by hand is extended thinking, the manual mode from earlier Claude models, and it is deprecated on Claude Sonnet 4.6. The mode to use is adaptive thinking, in which Claude Sonnet 4.6 decides for itself how much to think. That decision is the one the classifier was trying to make.

The developer still has a control. Adaptive thinking is steered by the effort parameter, whose default on the Claude API is `high` for Claude Sonnet 4.6. Switching to it also aligns the helper with Claude Sonnet 5.6, where adaptive thinking is always on.